During a batch run, Fatima's labeling service gets a `503` while updating a Claude project. She isn't sure whether the change went through and is afraid that sending it again could cause harm, so her code currently stops and pages a human.

For Update Project Tags, the Claude Admin API endpoint in beta for eligible Claude Enterprise organizations, a write that comes back with `503` may in fact have applied, so she can't treat that status as proof that nothing changed. Retrying the write is safe, though. Fatima can have the service resend the same request to `POST /v1/organizations/apps/projects/{claude_project_id}/tags` with the same `tags` body rather than halting. Her logs should also avoid recording a `503` as "not applied", since the project may already hold the new values.